An app that wants to show users suggested AI Companion questions can fetch them from the Zoom Meeting SDK for Windows once AI Query has started. They come back as a pointer to a list of `const zchar_t*` strings, so the partner-built Zoom plugin's example tests that pointer before reading its size with `GetCount()` and each entry with `GetItem(i)`. The call that produces the list, made on the `IMeetingSendQueryHandler` passed to `onQueryStateStarted`, is `GetDefaultQueryQuestions()`.

```cpp
void onQueryStateStarted(IMeetingSendQueryHandler* pHandler) override {
    if (pHandler) {
        IList<const zchar_t*>* defaultQuestions = 
            pHandler->GetDefaultQueryQuestions();
        if (defaultQuestions) {
            // iterate with GetCount() and GetItem(i)
        }
    }
}
```